**Q: What URL and headers do I use to start a Claude Managed Agents session on Amazon Bedrock?**

Send a `POST` to the Bedrock host for your AWS Region, at the path `/anthropic/v1/sessions`. Managed Agents is called through a beta API, and Anthropic's example request for Create Session on Amazon Bedrock carries three headers: a JSON content type, the API version `2026-10-21`, and the beta flag `managed-agents-2026-04-01`.

```
POST https://bedrock.$AWS_REGION.amazonaws.com/anthropic/v1/sessions
Content-Type: application/json
anthropic-version: 2026-10-21
anthropic-beta: managed-agents-2026-04-01
```

Replace `$AWS_REGION` with your Region. The example request is also signed with AWS SigV4 credentials, and a successful call returns a 200 response holding the new session object.